**Downgrading a repo from write to read-only in a Claude Tag Bundle**

*`acme/api` has write access. I sent only the read-only list with it added, and the update was refused. How do I move it?*

Put both lists in a single Update Bundle Repositories request. The Claude Tag API (beta, Claude Enterprise only) has a rule for one-list requests: an entry you add can't cover a repository that the Bundle already holds in the list you didn't send. That applies in either direction.

Suppose the write access list holds `acme/api` and `acme/web`, and the read-only list is empty. This body makes the move:

```json
{
  "repositories": ["acme/web"],
  "read_only_repositories": ["acme/api"]
}
```

Each list you send is replaced, so include every entry you want to keep.